An energy utility's developers already have several workspaces and want their new maintenance-scheduling assistant covered by safeguards. Their first idea is to flip a setting on the Default Workspace.

That workspace can't use Enterprise Frontier Safeguards (EFS, in beta). On Claude Models on Google Cloud (Anthropic managed), create a new workspace at `https://platform.claude.com/settings/workspaces`, even when others exist.

If the **Enterprise Frontier Safeguards** card is selectable during creation, choose it, pick your bucket under both storage settings (**Sealed Safety Data storage** and **Safety Case and Transcript storage**), add your key if you use one, and create the workspace. Otherwise, unless your organization has Legacy Zero Data Retention (ZDR), create the workspace, open the Data retention page, switch from **Organization** to that workspace, make the same selections, and save once at the end. Hold back all requests until the setup-check stage.